`OfWebFetch` and `OfWebSearch` are variants of `anthropic.BetaManagedAgentsAgentToolConfigParamsUnion` in the Anthropic Go SDK. They configure the `web_fetch` and `web_search` tools of the Claude Managed Agents agent toolset. Giving each one `Enabled: anthropic.Bool(false)` in the toolset's `Configs` slice, which holds per-tool settings, turns both web tools off for an agent created with `client.Beta.Agents.New`.

```go
Configs: []anthropic.BetaManagedAgentsAgentToolConfigParamsUnion{
    {OfWebFetch: &anthropic.BetaManagedAgentsWebFetchToolConfigParams{Enabled: anthropic.Bool(false)}},
    {OfWebSearch: &anthropic.BetaManagedAgentsWebSearchToolConfigParams{Enabled: anthropic.Bool(false)}},
},
```